**Why the webhook sender hears nothing from Claude**

A CI pipeline posts a build failure to a Claude Code webhook channel, and Claude starts opening files and running commands in the terminal session, yet no message from Claude travels back over the webhook. That is expected when the channel server exposes no reply tool, because replies depend on one. Channels are research preview MCP servers that bring outside events to Claude, and a channel built to deliver events without a return path is called a one-way channel.